The head of infrastructure at a logistics firm had just signed a contract with a monitoring vendor and worried that tracing data from Claude might only work with some other product. Her question was simple: would her chosen platform be able to receive it?

The answer depends on one thing. Anthropic's OpenTelemetry export, which is in beta, sends traces to any platform that accepts OTLP, the OpenTelemetry protocol for delivering trace data. If her vendor accepts OTLP, it can receive spans for Messages API requests and Claude Managed Agents sessions. She checked the vendor's ingestion options for OTLP support, found it, and planned to point an OpenTelemetry destination in the Claude Console at that platform. Anthropic announced the beta on October 14, 2026, for API accounts.